A Claude project can receive its files in two ways. The first is to drag the files into the project. The second is available to people who use the desktop app: they can point the project at a folder, and Claude reads the files from their computer. A teacher adapting a unit's textbook pages in Claude Cowork, for example, could either drag the pages in or point the project at the unit's folder.